The Groups tab of the parent organization console at admin.claude.com shows every group under the parent with its member count, and supports filtering by source and searching by name. It belongs to Claude centralized management, in beta on Enterprise plans. Groups synced from a directory carry a SCIM badge, and their name and membership come from the identity provider. "Add group" creates a group by hand, which can be opened to rename it or to add and remove members by name or email. A group is deleted from its actions menu.